Which host receives an API request from the latest Claude Platform `ant` CLI when the command carries `--profile` and nothing is piped in as a key or token? The fallback is `https://api.anthropic.com`, used when the profile stores no `base_url`. A stored `base_url` replaces that fallback. `ANTHROPIC_BASE_URL`, normally one way to change the host, plays no part in this case. The setting that outranks both the profile and the fallback is the `--base-url` flag.